Automatic grading and revision is the reason to pick one kickoff event over the other in Claude Managed Agents. When a session must hand back a single checkable thing, for instance a written report, you supply a rubric; the harness grades every iteration by it, and the agent keeps revising until it passes. You get this behavior by starting with `user.define_outcome`, the default kickoff for one deliverable such as an artifact, report or PR. It replaces `user.message` for that start, so do not send a message alongside it as a second kickoff.